**Worked example: reading an automated setup after Claude Code 2.1.321**

Suppose a team uses Claude Code in headless sessions, `-p` runs, a self-hosted runner, a Windows machine and Cowork cloud sessions. After moving to 2.1.321, they notice five things, each explained by the release.

First, someone edits a mod in `.claude/skills` and a running headless session picks up the edit. Headless sessions now reload those mods when their files change. Setting `CLAUDE_CODE_PLUGIN_DIR_WATCH=0` turns the reloading off.

Second, in a `-p` run, a mod calls `$.mcp.call` for a tool covered by a developer's ask rule, and no prompt appears. Mods' own tool calls, through `$.tool.call` or `$.mcp.call`, raise no permission prompt under the user's ask rules or in `dontAsk` and `-p` runs. A deny rule or organization policy would still apply.

Third, an on-demand runner exits 0 after the server turns it away because its session had ended. A refusal for not being needed (session ended or paused, work order superseded) previously gave exit code 1.

Fourth, on Windows, Claude Code passes over a git reachable through a UNC PATH entry. For programs it starts itself, it skips relative and UNC entries and links onto a network share, and it picks up PATH changes made in settings.

Fifth, their PostToolUse hook fails to swap the plan in a Cowork cloud session. There, Claude reads the original ExitPlanMode plan and the original AskUserQuestion answer.